**I'm new to this. Once `/ip-legal:takedown --counter` gives me a DMCA counter-notice, it's good to send, right?**

No. Counter mode of the takedown skill, part of the ip-legal plugin in Anthropic's claude-for-legal repository, closes with a note to the reviewer that opens: "This is a draft counter-notice for attorney review, not a counter ready to send." The note explains why. Sending the counter-notice is a sworn statement, and it consents to federal court jurisdiction in the claimant's district. For those reasons a licensed attorney reviews it before submission, and the note ends with "Do not send this unreviewed." This closing note is shown only in chat.